A board chair is tired of reports that only compare this year with last year, and she wants to know how her charity stacks up against others without hiring a firm. Scott Burns, President and CEO of Montgomery County Food Bank, answered that question with public records. He downloaded Form 990 filings, the financial statements nonprofits publish, from local peers and similarly sized food banks across the country. Claude compared government funding against donor funding, pounds distributed, meals and fundraising efficiency. The benchmarking replaced work that would have gone to outside consultants and gave the board a view beyond year-over-year growth. Burns then ran the same comparison event by event to decide where staff time returns the most.